**Q: Worried about cost. If my Claude Managed Agents agent starts a workflow with lots of agents, how do I cap spending? Would a budget of "500" mean $500?**

Set a session budget, and no: the amount is in cents, so "500" is $5. A $500 cap would be "50000".

The budget matters because every agent in a workflow run consumes tokens. A run is the background execution of a dynamic workflow, the program that an agent writes to run many agents under multiagent orchestration (beta). A session budget caps what the session spends with its workflow runs included, so the tokens those background agents use fall under the same cap as the rest of the session.